**Where to look when debugging an MCP server in the terminal**

Output that a connected stdio server writes to `stderr` appears under `o`, the Console tab. HTTP traffic for a server using SSE or Streamable HTTP appears under `n`, the Network tab, where a `DISC` label marks a Server Card or AI Catalog request. The JSON-RPC record of requests, responses, and notifications is under `p`, the Protocol tab. All three belong to the MCP Inspector TUI, the Inspector's terminal client.